Environment variables are the stricter route for setting rates in the Claude for Manufacturing plugin. A plant that prefers it sets variables such as `MFG_LABOR_RATE` or `MFG_BURDEN_RATE` in the environment its Claude session runs in. The `onboarding` skill then confirms by name that the value is readable, for example "burden rate is set", and never by value. The plant profile records the rate as set in environment:

```markdown
- **Labor rate:** set in environment (MFG_LABOR_RATE)
```